**Q: I heard the MCP SDK serves skills to Claude for you. I'm on Python and can't find the helper anywhere. What's it called?**

There isn't one. The MCP Python SDK (`mcp` 2.3.0) has no skills helper. The automatic support you heard about belongs to the TypeScript SDK (`@modelcontextprotocol/server` 2.5.0), which declares the Skills extension, computes file digests, and answers the skill requests.

A Python MCP server can still serve skills to Claude. Add the Skills extension's methods with the Python SDK's `Extension` class. Your server needs to declare `io.modelcontextprotocol/skills` in its `server/discover` response and answer `skills/list`, `skills/get`, and `resources/read`. Each of those three results includes `resultType: "complete"`, an integer `ttlMs`, and a `cacheScope` of `"public"` or `"private"`.